**Q: I came across something called Vaisala Xweather in the Claude marketplace. What is it?**

Vaisala Xweather is a weather plugin with a listing in the Claude marketplace on claude.com, at claude.com/marketplace/plugins/vaisala-xweather. Its tagline reads "Access real-time, forecast, and historical weather." The listing describes it as providing access to weather intelligence across those three time frames, intended for analysis and planning. The listing page has an "Add to Claude" link and names the plugin's tools, which include `xweather_get_current_weather` for present conditions, `xweather_get_forecast_weather` for expected conditions and `xweather_get_historical_hail` among the tools for past events.